Before estimating where Claude API spend goes, a developer can often measure it for free. How often the prompt cache is hit, how tokens divide between input and output, and how much thinking costs can all be read from records the application may already keep. One representative day of those records is the sample a cost profile works from, and no paid API calls are needed to obtain it. The records in question are per-request logs of `response.usage`.